Anthropic's Compliance API, the family of endpoints under `/v1/compliance/*`, is the route Anthropic recommends when a Claude Enterprise team needs the content of Cowork or Claude Code sessions. Its session endpoints return retained transcripts on request and require a Compliance Access Key. It is not the only feature that can hold this material: OpenTelemetry logging, which streams telemetry to a collector your organization runs, can capture prompts and responses too. For retrieving session content, Anthropic still points to the Compliance API.